**`bind source path does not exist` before an MCP tunnel certificate renewal**

`bind source path does not exist` is a message Docker can report when all of `data/` was lost on a Docker Compose install of a Claude Enterprise MCP tunnel. If the server certificate expired or didn't renew and that directory is gone, create the data directory again first. A second prerequisite applies on Helm and Docker Compose when the setup component issues the certificate: if the last setup run failed, run setup again before the renewal.